`verify/` is the prefix for test objects in an Amazon S3 bucket used as Enterprise Frontier Safeguards (EFS, in beta) customer-owned storage. Anthropic works there through the `verify` IAM role, which writes, reads and deletes test objects and their versions and lists object versions in that prefix. Outside it, the role reads the bucket's configuration, can list `inventory/`, and can read the inventory report manifests stored under `inventory/`.